# Trail of Bits and Claude in Security Research

Anthropic keeps a page on claude.com called "Powered by Claude", which it describes as "A curated list of businesses that use Claude to build better, faster, and safer." Each business on the page has a short listing of what it does and one or more category tags. Trail of Bits appears there, as do Triple Whale, Uptycs and Vanta.

According to its listing, Trail of Bits applies Claude to source code. The company uses Claude to enhance program analysis, and the purpose of that analysis is security and vulnerability research. The directory files the company under three categories: Cybersecurity, Data and analytics, and Coding tools.

The listing describes two kinds of engineering work. The first is building new things: Trail of Bits says it develops custom tools that target specific vulnerabilities. The second is improving what already exists. The company says it makes traditional security tools better, and it gives three examples of such tools:

- fuzzing
- rules-based analysis
- secure software configurations

Trail of Bits closes its entry with its own assessment of the model. In the company's words, "Claude is ideal for rapid prototyping and exploring security-related ideas." This judgment belongs to Trail of Bits, and the listing refers to Claude in general without naming a particular model version.

Read as a whole, the entry gives a purpose (vulnerability research in source code), two lines of tool work (custom tools and improved traditional tools), and an opinion about where Claude fits well (prototyping and exploration).